A new logistics analyst hears that a carrier decision was made in a private Teams channel he hasn't been added to. He asks Claude to dig up the discussion, hoping it sees more than he does, and nothing comes back. That result follows from how Claude's Microsoft 365 connector handles access: his own permissions apply. Claude can only access data that he can already see in Microsoft 365. If he isn't a member of a private Teams channel, or has no access to a SharePoint site, Claude can't reach that content either. A private channel that he does belong to is searchable, so what he needs is membership in the channel itself. Teams and SharePoint are available through the connector only with a work or school account.